**I had it in my head that effort comparisons only work on Anthropic's first-party API, and Google Cloud users are out of luck. True?**

That's mistaken. Comparing Claude effort levels, meaning sending one prompt at each level and comparing tokens and time, is stable on both Google Cloud options and five other platforms:

- Claude Models on Google Cloud (Anthropic managed)
- Claude Models on Google Cloud (Google managed)
- Claude API
- Amazon Bedrock
- Amazon Bedrock (bedrock-runtime)
- Claude Platform on AWS
- Microsoft Foundry

It is also marked as eligible for ZDR, with restrictions that apply to Covered Models. The effort levels themselves differ by model, so remove any level your model lacks before running the comparison.